Who asked for what? A fintech team's activity summary tries to answer that by scanning message text for names, because several colleagues send requests into one session that an agent owns.

Name matching is unnecessary where the Compliance API can attribute the message. On agent-owned sessions, each message from the remote session messages endpoint (`/v1/compliance/apps/sessions/remote/{session_id}/messages`, Claude Enterprise organizations only) has a `sent_by_user_id` field. It records the user who sent that particular `user` message, provided a sender is attributable.

In every other case the value is `null`. That covers all `assistant` messages, along with `user` messages that have no attributable sender. The summary should credit a request to a colleague only when `sent_by_user_id` holds a value and should label the rest as unattributed. It also should not assume that a human typed those, since not every `user` message in a remote transcript comes from a person.